**Q: So the `k12-lesson-plan-creation` skill pulls an Illustrative Mathematics lesson and pastes the activities into my plan?**

It looks up a lesson, but pasting is ruled out. For math, this skill in anthropics/k12-teacher-skills makes two Learning Commons Knowledge Graph calls:

```
find_curriculum_lessons(caseIdentifierUUID=<uuid>, author="Illustrative Mathematics")
find_materials_for_lesson(lessonIdentifier, materialSource=["lesson", "activity"])
```

The first takes the standard's identifier, and Claude is told to select the single most relevant lesson from its results, with grade-level match considered first. The second fetches that lesson's overview and activity materials in one call. What gets extracted is limited to activity names and sequence, the problem types and unknown positions addressed, and any explicit discourse moves. Full activity narratives and student-facing text are discarded and must not be reproduced verbatim.